**Q: A teammate says Claude caches prompts by default everywhere, so there's nothing to configure. True?**

Your teammate is right about one product only. In Managed Agents, prompt caching is always on. Cache entries there use a 5-minute lifetime by default, and the session's usage shows both cache reads and cache writes.

The Messages API is opt-in. You enable prompt caching by including `cache_control` in the request, and you have two places to put it: at the top level of the request, or on individual content blocks. So code that calls the Messages API directly needs that field added before it benefits from reusing a cached prompt prefix, while a Managed Agents session needs no opt-in.